**Does change-request in the Operations plugin cover rollback?**

It does. The `change-request` skill, one of the skills in the Operations plugin for Claude, creates a change management request that contains both an impact analysis and a rollback plan. The skill is meant for proposing a change to a system or a process when that change needs approval. Preparing a change record for CAB review is another of its listed uses. Change management is also one of the five areas that the Operations plugin's marketplace listing names, alongside vendor management, process documentation, capacity planning, and compliance tracking.